**Troubleshooting postmortem drafts in Claude Cowork**

**The Engineering plugin isn't available.** If your admin manages plugins and hasn't made it available yet, skip that step. The postmortem prompt works without the plugin and its `/incident-response` skill.

**Datadog isn't connected.** This connector is optional for a postmortem. When added, it attaches the error-rate and latency graphs for the impact window.

**The timeline reads like a recollection.** Check whether the prompt asked for a summary. Asking Claude to reconstruct the sequence with timestamps grounds the timeline in evidence instead of memory.

**The cause section names one culprit.** Ask for the root cause and the contributing factors as distinct items, which forces a real causal chain in place of a scapegoat line. Also state the tone: "Be blameless: describe what the system did, not who made a mistake." Wording that stays on system behavior lets the document survive review.

**The structure or voice doesn't match the team's.** Drop an example you like into the working folder that Claude is pointed at, and Claude follows its structure and voice.

**It's unclear which claims to verify.** Add "flag anything you're not confident about" to the prompt. The flags show where to start reviewing.

**The same corrections recur on every incident.** A plugin skill is only a starting point. You can customize it with your practices or save finished work as a skill of your own:

```
Make what we've done in this task so far into a skill, or edit the /incident-response skill with my feedback.
```

After a few minutes of conversation, it runs with your standards from then on.